`effort-2025-11-24` and `interleaved-thinking-2025-05-14` are the two beta headers to delete from Messages API requests that migrate from Claude Opus 4.5 to Claude Opus 5.6, a model that needs fewer headers. One more header changes form. If the Claude Opus 4.5 code sends `fine-grained-tool-streaming-2025-05-14`, take it out and put `eager_input_streaming: true` on each user-defined tool for which fine-grained streaming is needed.